Reels, captions, carousels and weekly content calendars are four kinds of Instagram material that one Claude marketplace plugin says it can write. The same listing states that a user's Instagram comments, posts and insights can be managed from the conversation itself. Both claims come from the listing for the Saypage plugin, which can be added to Claude.